**The `limit` parameter of List Credentials**

`limit` is an optional numeric query parameter (int32) on List Credentials, the beta Claude API endpoint `GET /v1/vaults/{vault_id}/credentials`, which lists a vault's credentials. It sets the maximum number of credentials returned on one page of results. When it is left out, the value is 20. The highest value it accepts is 100.

```bash
curl "https://api.anthropic.com/v1/vaults/$VAULT_ID/credentials?limit=50" \
    -H 'anthropic-version: 2026-10-21' \
    -H 'anthropic-beta: managed-agents-2026-04-01' \
    -H "Authorization: Bearer $ANTHROPIC_API_KEY"
```